**Confirmation received: test now or wait?**

That depends on the cloud. If your customer ran the setup for a Google Cloud Storage bucket, hold off for 10 minutes while the grants take effect. The Amazon S3 steps include no such wait. Then complete the connection for Enterprise Frontier Safeguards (EFS) on Claude Platform by the method that you are using: activate the bucket with the Admin API as you would your own, or click **Test setup** in the Claude Console.